# How `SKILL.md` is loaded on activation

`SKILL.md`, the required file of an Agent Skill, is loaded in its entirety once an agent has decided to activate that skill. The agent reads the whole file at that point, not a selected portion. For this reason, the Agent Skills format suggests that authors consider splitting longer `SKILL.md` content into referenced files, meaning separate files in the skill directory that `SKILL.md` points to.